**`file_upload` and `javascript_exec`: off for security**

`file_upload` and `javascript_exec` are the two members of the Claude API's browser use tool that start disabled on security grounds. Each one enlarges the set of things a manipulated webpage could make Claude do. Turn one on only when two things are true: your executor (the application code that carries out browser calls) implements the member, and the task needs it. Opting in happens through `configs` on the toolset entry:

```json
{
  "type": "browser_toolset_20260801",
  "configs": {
    "file_upload": { "enabled": true }
  }
}
```